**Briefing: what Claude Code 2.1.206 and 2.1.207 changed for cloud-provider users**

Claude Code, Anthropic's agentic coding tool, can run against Claude models through cloud providers. Two consecutive releases changed how it behaves there.

*Default model.* Version 2.1.207 changed Amazon Bedrock, Vertex and Claude Platform on AWS to default to Claude Opus 4.8.

*Auto mode.* This permission mode had needed the `CLAUDE_CODE_ENABLE_AUTO_MODE` opt-in on Bedrock, Vertex AI and Foundry. As of 2.1.207 it became available on all three without that opt-in. An administrator who does not want it can turn it off with `disableAutoMode` in settings.

*Where settings are read.* The same release stopped trusting two files that live inside the repository for certain values. Auto mode no longer reads `autoMode` from `.claude/settings.local.json`, and `~/.claude/settings.json` should be used instead. Plugin option values (`pluginConfigs`) are no longer read from the project-level `.claude/settings.json`; only user settings, `--settings` and managed settings are honored.

*Startup on Bedrock.* One release earlier, 2.1.206 fixed a startup hang lasting several minutes. It occurred when an `awsCredentialExport` helper was used on a network with restricted egress.

*Gateways.* Also in 2.1.206, `/login` gained support for Anthropic-operated public gateway endpoints.

*Review quality.* Version 2.1.206 improved the quality of `/code-review` findings on claude-opus-4-8 across all effort levels. That is the model that became the default on Bedrock, Vertex and Claude Platform on AWS in the next release.

A smaller addition in 2.1.206 was directory path suggestions in `/cd`, matching the behavior of `/add-dir`.